**What does the code-modernization plugin's preflight look for when it checks whether my source tree is complete?**

That is Check 4, Source completeness, in the `modernize-preflight` command. A dependency map is only as good as what is in the tree, so the check looks for your stack's equivalents of four things. The first is referenced-but-missing includes, meaning copybooks, headers and imports that resolve nowhere; it counts them and lists the top names. The second is deployment and config descriptors. The third is data definitions: DDL, schemas, record layouts and ORM mappings. The fourth is binary-only artifacts, such as load modules, jars and DLLs that have no source, which it flags at this stage.